**How messages travel between MCP clients and servers**

Communication between a Model Context Protocol (MCP) client and server runs in both directions and is expressed in JSON. Some messages come as a pair, a request and its result, while others are notification messages, which form a separate category. The distinction between these two kinds is set out in the MCP message specification.